**Q: We just started on Claude for Enterprise and I can still open my old chats. I'd heard Anthropic deletes things within 30 days. Why are they there?**

The automatic deletion within 30 days that you heard about is the standard for inputs and outputs sent through the Anthropic API. Commercial products that let you save and continue conversations with Claude work differently. In Claude for Work, Claude for Enterprise, Anthropic Console and similar products, Anthropic retains your chats and coding sessions in the product so that your experience stays consistent. Seeing older conversations is therefore expected. If you want one gone, you can delete it from your dashboard at any time.